**Vendor intake form, completed: Claude Sonnet 5.5**

An engineering manager filled in this form to register a model that an existing receipt-tagging tool depends on.

**Product and status.** Claude Sonnet 5.5 from Anthropic, with lifecycle status Active (legacy). It can still be called, but it has a successor.

**Successor.** Claude Sonnet 5.6 is the current Sonnet model, and users of Claude Sonnet 5.5 should consider migrating to it.

**Release date.** September 28, 2026.

**Earliest retirement.** Not sooner than September 28, 2027, which is one year after release. This date is a lower bound and not a scheduled shutdown.

**Data types.** Text and images go in, and text comes out. Receipt photos are valid input.

**Where it can be obtained, and under which model ID.** There are seven platforms:

1. Claude API: `claude-sonnet-5-5`
2. Claude Platform on AWS: `claude-sonnet-5-5`
3. Amazon Bedrock: `anthropic.claude-sonnet-5-5`
4. Amazon Bedrock (bedrock-runtime): `global.anthropic.claude-sonnet-5-5`
5. Microsoft Foundry: `claude-sonnet-5-5`
6. Claude Models on Google Cloud (Google managed): `claude-sonnet-5-5`
7. Claude Models on Google Cloud (Anthropic managed): `claude-sonnet-5-5`

**Portability note.** Five of the seven platforms use the same unprefixed ID. Only the two Amazon Bedrock offerings add a prefix, and their prefixes differ from each other, so a move between those two also requires a new model ID.

**How to verify specifications.** The Models API reports limits and capabilities programmatically, so a script can refresh this record without manual lookup.